**My understanding is that the Revealed connector only reads data, so Claude can't use it to change my CRM records or send email. Is that right?**

Yes. The Revealed connector for Claude is read-only. Data moves in one direction: the connector surfaces account and signal data from Revealed, the account intelligence product for healthcare and life sciences commercial teams, into Claude. It never writes back to Revealed, so your data there is not altered through the connector. It also never touches your CRM, your email, or your calendar. If Revealed's ranked recommendations suggest a next action on an account, the connector shows you that recommendation in Claude, but it does not log the action in a CRM, send a message, or book a meeting.